**Leave the current CloudFormation stack as it is**

The existing CloudFormation stack for an Enterprise Frontier Safeguards (EFS) bucket must not be updated to point at a different Amazon S3 bucket. EFS is in beta on Claude Platform. Repointing the stack makes Anthropic lose access to the old bucket at a time when that bucket still holds your data. When you change buckets, deploy a second stack dedicated to the new bucket. Terraform users follow the same rule with folders: the new bucket's configuration goes in a folder of its own.